**All my client drafts already live in one folder on my computer. How do I get Cowork to work from that instead of rebuilding everything?**

Choose "Use an existing folder" when you create a classic project in Claude Cowork. The folder you pick becomes the context for the new project, meaning material that Claude can reference. After selecting it, you name the project, choose where to save it on your computer, add instructions, and attach any additional files. Click "Create" to start using the project.

On Team and Enterprise plans without Chat and Cowork unified, a project created this way stays on that computer and isn't saved to your Claude account.